The bucket is planned and the sprint is scheduled, but a developer at an airline-crew scheduling vendor can't start: nobody knows who signs up for the zero-retention arrangement with customer-owned storage, or where in the Claude Console to do it.

The arrangement is Enterprise Frontier Safeguards (EFS), in beta, and the place is the Programs page in the Claude Console at https://platform.claude.com/settings/programs. The order is as follows:

1. Check the Programs page. If it doesn't show **Enterprise Frontier Safeguards**, the organization applies for it.
2. Wait for Anthropic to confirm that the organization is eligible.
3. Have an Organization Admin accept the terms from the Programs page.
4. Follow the EFS setup guide for the platform in use.

Access differs on two platforms: Amazon Bedrock goes through AWS, and Claude Models on Google Cloud (Google managed) goes through the Anthropic account team.